**Q: Just got handed a Vi-CELL BLU export. What do the ID, date, viability and count columns become in Allotrope terms?**

For the Vi-CELL BLU cell counter, the field classification guide of the instrument-data-to-allotrope skill (Bio-Research plugin, anthropics/knowledge-work-plugins) gives these Allotrope Simple Model (ASM) mappings. Sample ID becomes `sample_identifier`, Analysis date/time becomes `measurement_time`, and Analysis by becomes `analyst`. Viability (%) maps to `viability`. Viable (x10^6) cells/mL maps to `viable_cell_density` and Total (x10^6) cells/mL to `total_cell_density`. Cell count goes to `total_cell_count`, and Viable cells goes to `viable_cell_count`. These mappings are derived from the Benchling allotropy library, and the guide points to the instrument's parser source code as the authoritative reference.